An agent that prepares weekly stock summaries for a plant nursery has started returning reports with whole categories missing. The prompt hasn't changed, and the developer's first instinct is to rewrite it.

Before that, two places in Claude Managed Agents (beta) deserve a look. The first is the session's events, because a session reports errors through `session.error` events. The second is the tool results, since tool failures often explain unexpected agent behavior.

Both are visible in the Claude Console's session viewer, which Developers and Admins open from `platform.claude.com/sessions`. In the viewer's Inspector side panel, the **Events** tab lists every raw event on the current thread with its JSON. The **Tools** tab shows each tool's failures, call counts and median duration, and selecting a tool lists its calls so the developer can jump to one in the transcript.